The Claude Files API is particularly useful alongside the code execution tool, where it serves both ends of a job. On the way in, it supplies inputs such as datasets and documents that were uploaded beforehand and are referenced by `file_id`. On the way out, it lets the developer download what the tool created, such as charts.